**Do abandoned Claude Desktop SSH sessions run on the server forever?**

*People connect once, wander off, and I worry that Claude Code processes will pile up. Is there a cutoff, and can I tighten it? We have Linux and macOS hosts.*

There is a cutoff. On a Linux or macOS SSH host, Claude Desktop's remote server and the Claude Code engines under it (the processes that run each session) stop after 30 days with no connection from Claude Desktop. That 30-day stop requires Claude Desktop 1.52386.0 or later.

On a Linux host, an administrator can also set a shorter limit, and it applies to every SSH user of that host. The shorter limit requires Claude Desktop 6.6395.0 or later on each device that connects, so check your users' versions. It is available for your Linux hosts, while the macOS hosts have the 30 days.